Sending the request again with streaming off is one way to recover after a Claude stream finishes in a refusal that was never passed to another model. Handling the refusal directly in application code is the other. A developer faces this choice when the refusal had no credit token, which the SDK middleware needs to continue a stream, even if fallback models remain on the list. The middleware is client-side fallback, a beta feature that retries refused requests on developer-listed models.